A build-troubleshooting script asks Claude to read a library's changelog online and run a local version check. It prints the first reply and gets no diagnosis, only two requested actions.

The reply mixes web fetch, a server tool that the Claude API runs, with a client tool that the script runs. The API waits for the client output first. With the Python SDK, where `output` is what the local check returned:

```python
tool_results = [
    {"type": "tool_result", "tool_use_id": block.id, "content": output}
    for block in response.content
    if block.type == "tool_use"
]

if response.stop_reason == "tool_use" and tool_results:
    continuation = client.messages.create(
        model="claude-opus-5-6",
        max_tokens=4096,
        tools=tools,
        messages=[
            *messages,
            {"role": "assistant", "content": response.content},
            {"role": "user", "content": tool_results},
        ],
    )
```

The `block.type` filter skips `server_tool_use` blocks, which take no `tool_result`. Passing the same `tools` keeps the deferred fetch defined, and it runs on this request.